An author whose SEP (a proposal to change the Model Context Protocol specification) adds or modifies a tool annotation has a community group whose scope covers reviewing it. Proposals about trust and sensitivity, about agency, about model preferences and about other annotation themes all fall under that review. The body that discusses such proposals and gives non-binding feedback is the MCP Tool Annotations Interest Group.